**Deleting one metadata key from a vault**

Leaving a key out of an update does not remove it from a Managed Agents vault, because omitted keys are kept. Removing a key requires sending it with the value null, while sending it with a string adds or overwrites it. These patch rules belong to the optional `metadata` parameter (a map or null) of the Claude API's beta Update a Vault endpoint, `POST /v1/vaults/{vault_id}`. A vault stores credentials that agents use during sessions. The following body deletes the `environment` key:

```json
{"metadata": {"environment": null}}
```